Before launching a trip-itinerary widget for Claude, Oskar worries that a user planning two holidays in two separate chats could see one chat's widget switch off the other's. His widget copies disable each other by broadcasting on a fixed channel name.

For an MCP App, the answer depends on the iframe origin, because `BroadcastChannel` works only within the same origin. Whether the resource sets `_meta.ui.domain` determines how far that origin reaches. Leaving it unset is the default, and in that case Claude derives the origin from both the conversation and the connector. The broadcast therefore stays inside one conversation.

Oskar's resource has no `ui.domain`, so a plain name such as this one is enough:

```ts
const channel = new BroadcastChannel("my-app-cart-supersede");
```

Setting a fixed `ui.domain` later could widen the origin across conversations and tabs, which would call for a second look.